**Suggestions that follow from a client review**

Once a portfolio has been reviewed, six kinds of suggestion can follow. Two carry conditions: rebalancing trades depend on allocation drift exceeding thresholds, and Roth conversion opportunities are raised only if applicable. The other four are tax-loss harvesting opportunities, planning for cash deployment or withdrawals, beneficiary updates or estate planning needs, and a review of life, disability and long-term care (LTC) insurance. Claude is asked for these in the Proactive Recommendations step of `client-review`, a meeting-prep-agent plugin skill in Anthropic's anthropics/financial-services repository, whose README says every output is staged for human sign-off.